**Quick one: is the stuff Claude pulls from my Google account encrypted?**

Yes. Data handled through Claude's Google Workspace connectors, which link Gmail, Google Calendar, and Google Drive to Claude, is encrypted both at rest and in transit. The retrieved data is stored on Anthropic servers and is kept together with the chat in which Claude fetched it. Deleting that chat deletes the retrieved emails, events, or document content that came with it.